Two decisions face a developer who sends Claude hard problems through the Claude API: whether Claude should reason before it answers, and how much of the reasoning to see. An inventory agent might reason ahead of a tool call and again after the result, while a chat interface might display a running summary followed by the reply. Both decisions belong to one Claude Platform feature, thinking. Its tokens are billed, and in a tool loop every `thinking` and `redacted_thinking` block should be sent back in its original order with the tool result.